**Is there a separate permission for putting away a thread?**

In a trivia-night question generator, hosts can click "done" on a whole agent run or on just one branch of it. The developer searched for a thread-level permission for the second case and found none.

Claude Models on Google Cloud (Anthropic managed) covers both actions with a single Google Cloud IAM permission, `sessions.archive`. The run is a session and the branch is one of its threads, and each has an archive route:

```
POST /v1/sessions/{session_id}/archive
POST /v1/sessions/{session_id}/threads/{thread_id}/archive
```

Only `roles/claude.user` and `roles/claude.admin` hold `sessions.archive`. A caller with `roles/claude.viewer` can read sessions and threads but gets an HTTP 403 error from either route. The developer grants `roles/claude.user` to the app's backend on the Google Cloud project, and both "done" buttons are then authorized.